Archive is the terminal lifecycle operation for a scheduled deployment in Claude Managed Agents (beta), the resource that starts agent sessions on a cron schedule. Once a deployment is archived, its schedule ends and the deployment cannot be modified. Pause differs on this point, since a paused deployment can later be unpaused and resume its schedule. The Python SDK form is:

```python
client.beta.deployments.archive(deployment.id)
```